A gateway address in Claude Tag's Federated agent access is an HTTPS host name only, with no path, port, query, or trailing slash. The host name needs a domain, like `gateway.example.com`, uses only letters, numbers, hyphens, and dots, and has at most 253 characters (current behavior, may change). The console rejects an IP address, a private-network name, an Anthropic-owned host, or a host cloud providers use for token exchange, and it names the reason. The connection check also refuses a host name that resolves to a private address.